**Q: I'm writing a slide on Anthropic's Voyage AI and its voyage-code-2 model. What were the headline claims?**

One correction first: Voyage AI is a separate entity, so "Anthropic's Voyage AI" is an error. The judge in the July 2, 2024 Claude Cookbook RAG guide's evaluation flagged exactly that phrase.

As for the claims, that evaluation credited Voyage AI's voyage-code-2 with two things: a 17% performance improvement, and state-of-the-art results on general-purpose corpora. Include both on your slide. An answer in the recorded run cited the 17% figure but skipped the general-purpose result, and it was marked incorrect for that omission. Date the claims as well, since they reflect a guide published in July 2024.